The QuickDesign skill (quickdesign plugin, anthropics/claude-plugins-community) sets a gender-neutral default for the speaker in video prompts. Claude is told to write `The person says: "..."` when uncertain, and to switch to `She says: "..."` or `He says: "..."` only if the reference image or the user's brief makes the gender unambiguous, as in "woman in glasses" or "my female avatar". Filenames and first-name guesses are not evidence. The skill's reasoning is that reference images come from users and could show someone male, female, neutral or non-human.